**Disconnected, but the work account still shows up**

While testing Claude Desktop on a Windows laptop, a support technician unlinks her Microsoft account and then links it again. The account picker lists her work account as before, so she suspects the unlinking did nothing.

It worked as designed. The Microsoft 365 connector in Claude for Government keeps sign-in tokens encrypted on the member's device, and they persist across restarts, so members aren't asked to sign in each session. Selecting **Disconnect** deletes the connector's stored tokens from that device.

Her laptop uses brokered sign-in, the path that opens the operating system's account picker instead of a browser. On that path the operating system manages the device's work or school account, so the account remains after **Disconnect**, and selecting **Connect** shows the picker again. To remove the account from the device, she uses Windows Settings under **Accounts > Access work or school**, or Company Portal on macOS.